Forecasts and analysis, analyst commentary on markets during the day, and quantitative data over time make up the three content types behind one energy market connector for Claude. The forecasts and analysis come in in-depth research publications, the intraday commentary comes in posts called EA Live posts, and the numbers come from a timeseries library. The connector that draws on all three is Energy Aspects.